Planning a budget for wet-lab follow-up, a principal investigator needs to know what a computational binder campaign left unanswered. Section 9 of the binder-gauntlet dossier template, "Not checked, and why," lists it. Binder-gauntlet is a skill in Anthropic's life-sciences GitHub repository for designing and checking de novo miniprotein binders. The section names every item from Parts A and B of the skill that was not run, along with the reason, such as tool absent, licence, time, or no sequence available. It also lists every lab-only property: expression/SEC (size-exclusion chromatography), affinity/kinetics, specificity panel, Tm (melting temperature), protease/serum stability, structure, immunogenicity assays, and PK (pharmacokinetics). The investigator can see both the skipped computational checks and the properties that require lab work.